**How often Claude Code ships trace spans**

With the beta tracing feature enabled, Claude Code exports its OpenTelemetry spans in batches, one batch every 5000 milliseconds unless told otherwise. A value of `1000` sends batches each second, and `10000` sends them every ten seconds. The environment variable that holds this number is `OTEL_TRACES_EXPORT_INTERVAL`, and it always counts in milliseconds rather than seconds.

```bash
export OTEL_TRACES_EXPORT_INTERVAL=10000
```